Managing an organization's resources through code became possible for Claude Platform users on November 21, 2024. An operations engineer who wants administration to be part of an automated workflow is the kind of user this release served, since the resources could now be handled programmatically. The interface that Anthropic shipped for the purpose that day is the Admin API.